The gotchas file for the proposal-builder skill in Anthropic's Small Business plugin instructs Claude to match the owner's proposal template exactly, including the parts that could be improved. Any improvements are to be offered separately, after the proposal is out the door. The file's reason is that a proposal that doesn't look like the owner's others gets rebuilt by hand, which is the exact work the skill exists to remove. It sums up the rule as "Familiar beats better."